`VerifyRole` is the CloudFormation resource behind `anthropic-efs-${RoleDigest}-verify` (`${RoleDigest}` is substituted by the template), the IAM role for "Test setup" and later checks on a customer-held Amazon S3 bucket in Claude Platform's Enterprise Frontier Safeguards (EFS). Its grants include listing `inventory/*` and `safeguards-data/inventory/*` and reading twelve bucket settings: location, versioning, lifecycle, encryption, public access block, ownership controls, object lock, request payment, replication, metrics, inventory and policy. Separate statements let it read the bucket's tags and Intelligent-Tiering configuration. This one lets it describe `RetentionKey`, the bucket's KMS key:

```yaml
- Sid: DescribeBucketKey
  Effect: Allow
  Action: kms:DescribeKey
  Resource: {"Fn::GetAtt": [RetentionKey, Arn]}
```